`/claude-api prompt-audit` is the command that the upkeep step (Step 5) of Anthropic's single-agent-loop-kit says to run on an agent's system prompt, its skills and its tool descriptions.

```
/claude-api prompt-audit
```

According to the kit, it flags instructions written for older models and proposes a diff. It comes after the leftover rules that no single subagent fold owned have been dealt with. Each team can also run the command on its own skills.